Five writers and three campaign owners report to Beatriz at a pet-supply retailer, and each keeps a private cheat sheet of tone rules and favorite calls to action. Review meetings get spent arguing over whether a sentence sounds like the brand.

Beatriz has already customized /draft-content, the drafting skill from the Marketing plugin, in Claude Cowork. Her version carries the team's voice rules, its CTA (call to action) library and its standard asset list. The fitting next step is to share that customized skill with her teammates. Every writer and campaign owner then produces from the same brand baseline, and review becomes about the idea rather than the tone. If she hadn't customized it yet, she could first ask Claude to edit the /draft-content skill with her feedback.